**The results-only `user` message**

A results-only `user` message is one that a Claude API application sends after Claude ends its turn, containing nothing but late results, the async tool results that arrive well after their calls. The application produced it and the user wrote none of it. If Claude's next response includes a risky call, such as a deploy or payment, this message must not be counted as the user's approval of that call.